Enabling a sub-agent without the tool categories it depends on does not cause a fatal error in Anthropic's Agent SDK workshop (anthropics/agent-sdk-workshop, Python). What happens is that the workshop runner prints a warning as an advisory notice. The condition for that warning is that the missing categories were declared for the sub-agent in `SUBAGENT_REQUIRES`, the optional dict of tool dependencies.